Being approved does not mean that views of covered content by Anthropic staff are being recorded yet. An organization gets the approval in one of two ways: it comes bundled with Enterprise Frontier Safeguards or Enterprise Data Controls, or the organization requests it through its Anthropic account representative. Either way, the approval by itself leaves the feature off. The feature that this approval applies to is Access Transparency.